**`anthropic-ratelimit-requests-*` headers on plugin responses**

The `anthropic-ratelimit-requests-*` headers are included in responses from the Claude Enterprise Plugins API and describe the rate limit that applies to the request. Two cases need attention. For marketplace validation, which is subject to both the read limit and its own cap, the headers report the 10-requests-per-minute limit. For a `429` response, they report whichever limit refused the request.